**Hi, I'm new to this. If I add the Expo connector to Claude, can the agent actually poke around in my app's screens to see whether things work?**

Yes, through the Expo connector's Devices feature. The agent starts iOS simulators and Android emulators, then taps, types, scrolls and takes screenshots to check your app. The connector's automation tools are:

- `automation_find_view`
- `automation_scroll`
- `automation_take_screenshot`
- `automation_tap`
- `automation_type`

For example, to check a form, the agent could start an Android emulator, type into a field, scroll down, tap the submit button and take a screenshot of the result.